The **Usage** tab in the Claude for Government Account portal reports on the signed-in user's personal allowance. It shows how much of that allowance has been used and when it next resets. The reset time matters because a filled limit pauses the user's access until the limit resets. The Account portal is the part of the web portal where each person views their own details.